Preserved thinking support on the compacting model is a condition for kept thinking in Claude API on-demand compaction (beta `compact-2026-09-04`). The thinking in kept turns, those that remain after the `compaction` block, verifies only if every compaction request made since that thinking was produced ran on a model with preserved thinking. One compaction request on a model without it is enough to stop the thinking from verifying.